**Q: I'm new to on-call work. If we have Splunk or ELK and a full stack trace, shouldn't that tell me why something failed?**

Not necessarily. Anthropic's October 2025 article "Fix software bugs faster with Claude" says a stack trace shows where code failed, not why a validation rule triggered or what an external service returned. Log analysis in tools like Splunk or ELK works, according to the article, under two conditions: the error messages point clearly to the problematic code, and the logs carry enough business context. Anthropic names a second limit as well. Production systems generate massive volumes of logs, and parsing them takes domain expertise.